After a developer adds a vendor's headers to the header of his bridge library, compile errors start appearing in the projects that consume it. He wants the vendor's types kept out of sight.

Pattern 2, Opaque void* Pointers, in the Zoom plugin's UI Integration Guide for Zoom Video SDK Windows (Anthropic's knowledge-work-plugins repository) addresses this for C++/CLI wrappers. Native objects are stored as `void*` members in the `.h` file:

```cpp
void* m_pNativeSDK;     // Actually INativeSDK*
void* m_pNativeSession; // Actually INativeSession*
```

The `.cpp` file casts them back to their real types with `static_cast`:

```cpp
INativeSDK* sdk = static_cast<INativeSDK*>(m_pNativeSDK);
```

The guide's reason is that native SDK headers often have complex dependencies. With `void*`, those headers need to be included only in the `.cpp` file, which prevents header dependency leaks and compile errors in consuming C# projects.